**Q: Can our Owner create the replacement connect token for our Claude Enterprise MCP tunnel today and go back to copy it next week, when I'm free to deploy?**

A: Going back to copy it won't work, because a new connect token is shown only once. The Owner should send it to you through your secrets manager when creating it. The Owner also leaves the old token active, since an install of the tunnel stack disconnects when its token is revoked. On your side, write down when the new token expires, because the tunnel client disconnects soon after expiry. Then switch every install that still uses the old token.